Five cents per million input tokens and 25 cents per million output tokens is the batch rate for prompts of up to 100,000 tokens on one Claude model. Longer prompts on that model move to $0.25 per million for input and $1.25 per million for output. The model with this length-dependent price on the asynchronous Message Batches API is Claude Haiku 5.5. Even its long-prompt tier is half the batch price of Claude Haiku 4.5, which is $0.50 for input and $2.50 for output per million tokens.